**When exactly does the C# `AnthropicClient` read its credential from the environment: at construction or later?**

Later. In the Anthropic C# SDK v13 (API version `2026-10-21`), a client built with no credential in code looks in the environment when it is first used. The visible effect is on errors: if `ANTHROPIC_PROFILE` names a profile that doesn't exist, the exception comes from the first request instead of from the constructor, where it used to be thrown. Put your handling for a missing profile around that first call. If you pass `ApiKey`, `AuthToken` or `ClientOptions.Credentials` yourself, no credential environment variable or profile on disk is read.